**Code review question: a teammate hand-writes "your memory lives at /mnt/memory/..." into every system prompt for our Claude Managed Agents. Necessary?**

It isn't. When a memory store (a public beta feature that keeps text documents across sessions) is attached to a Managed Agents session, a short description of its mount is injected into the system prompt automatically. That description covers the store's name, its path, the `instructions` text and the access level, and each attached store gets one. The agent therefore knows the store exists without anyone mentioning it.

If your teammate wants to steer how the store gets used, the optional `instructions` field on the `memory_store` entry in `resources[]` carries session-specific guidance of up to 4,096 characters.